Who does what when a school cafeteria's meal pre-order service needs its portion counter fixed? The developer has a reviewer and a test writer but no agreed order of work.

The engineering-lead pattern in Claude Managed Agents (beta) puts the sequence in the lead agent's `system` prompt:

1. The lead makes the code change itself, before delegating anything.
2. In parallel, it sends the changed paths and invariants to three concurrency reviewers, and the module path and test command to the test writer.
3. It merges the reviewers' findings and removes duplicates.
4. It checks each finding against the code before acting on it.
5. It fixes what holds up and has the test writer re-run.

Design decisions and the final summary stay with the lead. The re-run can be a follow-up message, because threads are persistent: a subagent called earlier retains its prior turns.